Requests from a greenhouse-monitoring program come back with a 400 error after its developer points the Anthropic Rust SDK at Claude Opus 4.6 on Amazon Bedrock. The AWS credentials and the model ID are both correct.

The missing piece is the API version. Models numbered 4.6 or lower don't support API version `2026-10-21` on Bedrock, and requests that send it can return a 400. For these models, the Rust client must set the `anthropic-version` header to `bedrock-2023-05-31` on the builder, ahead of `.build()?`:

```rust
use anthropic::platforms::bedrock;

let client = bedrock::ClientBuilder::from_env()
    .region("us-west-2")
    .default_header("anthropic-version", "bedrock-2023-05-31")
    .build()?;
```

No keys appear in this code because `from_env()` relies on the default AWS credential providers, such as the `~/.aws/credentials` file or the `AWS_ACCESS_KEY_ID` and `AWS_SECRET_ACCESS_KEY` environment variables.